**Wrapping an instruction so a session receives it**

To tell an agent what to do next from Python, build the message from the inside out. Put the words in a text block, place that block in a `content` list, and label the surrounding event `user.message`. Then hand a list of such events, together with the session ID, to `client.beta.sessions.events.send` in Claude Managed Agents (beta).

```python
event = {
    "type": "user.message",
    "content": [{"type": "text", "text": "Fix the type error in src/utils.ts."}],
}

client.beta.sessions.events.send(session.id, events=[event])
```